An MCP server at `https://staging.example.com:8443/api` can load in Claude Code even though `https://staging.example.com/api` is blocked. This occurs when `https://*.example.com/*` is in `allowedMcpServers`, where the `*` in the hostname matches every port, and `https://staging.example.com/*` is in `deniedMcpServers`, where the full hostname matches port 443 only. To block `https` servers on that host across all ports, the denylist entry needs a port wildcard:

```json
{ "deniedMcpServers": [{ "serverUrl": "https://staging.example.com:*/*" }] }
```